**`predefined_agents` in the lead's `subagents`**

`predefined_agents`, a list under `subagents`, is where the lead agent names the fetcher (reads the web) and the writer (makes changes) in a Claude Managed Agents (beta) three-agent split. The lead is the agent that the session runs. Java and PHP use `predefinedAgents`, and C# and Go use `PredefinedAgents` and `Subagents`. Agents connected this way share one sandbox, its files, and the vault credentials. For stronger isolation, run two sessions with separate environments and vaults, and let your application carry only fixed fields, such as an order ID, between them.